The debrief template is the last of four interview plan components listed in the interview-prep skill, which belongs to Anthropic's human-resources plugin. The skill describes it as a "Structured format for interviewers to share findings and make a decision." Claude includes the template in the complete interview kit that the skill produces.